Oluwaseun is the site reliability engineer who runs the Claude apps gateway for his company. During a failover drill, the Postgres database is unreachable for a short while as it switches over, and he wants the gateway to keep reporting itself ready through that brief gap.

Claude Code 2.1.282 added an option to the Claude apps gateway for this: `store.readiness_grace_seconds`. It exists so that `/readyz`, the gateway's readiness endpoint, can stay ready through a short Postgres outage, and a database failover is the example the Claude Code changelog gives. Oluwaseun sets `store.readiness_grace_seconds` for the gateway before the next drill. The option is described for short outages, which matches the switchover he is testing.